A procurement manager is drafting an email to a supplier and has forgotten that his team discussed the same company on a recorded Grain call last month. He never thinks to ask about meetings, because he does not remember there is anything to find. The `heads-up` component of the Meeting Memory by Grain plugin, listed in the Claude marketplace, covers this case. According to the listing, it gives the user a heads-up from Grain meeting history when their work names a specific person, company, account or project, even though they didn't ask about meetings. The trigger is the name in the work itself, so the supplier's name in his draft email is the kind of mention the component is described as responding to.